**Free and paid feed tables in the regulatory-legal config**

The feed configuration template written by the cold-start-interview skill of the regulatory-legal plugin (in Anthropic's claude-for-legal repository) holds two tables. The first lists free feeds regulator by regulator, and the second appears for paid feeds if they are configured.

```markdown
**Free feeds (always active):**
| Regulator | Source | URL/method |
|---|---|---|
| [name] | Federal Register API / RSS / manual | [endpoint or "manual entry"] |

**Paid feeds (if configured):**
| Service | Subscription | Alerts |
|---|---|---|
| [Paid feed provider] | [yes/no] | [alert names] |
| CourtListener | [yes/no] | [tracker names] |
```